Nothing leaves a mining company's network except by way of `proxy.example.corp` on port 3128, and a developer there is connecting Claude to the equipment-log tools. A Claude Enterprise MCP tunnel installed with Helm works behind such a forward proxy when two components get its address in `HTTPS_PROXY`: the setup component and the tunnel client.

```yaml
setup:
  extraEnv:
    - {name: HTTPS_PROXY, value: "http://proxy.example.corp:3128"}
tunnel:
  client:
    extraEnv:
      - {name: HTTPS_PROXY, value: "http://proxy.example.corp:3128"}
```

`values.yaml` already has a `tunnel` key with the ID and domain, so `client` goes under that key. Despite the variable's name, the address begins with `http://`. Leave `HTTP_PROXY` unset. The internal equipment-log server needs no `NO_PROXY` exemption either, since the forward proxy carries only connections to Anthropic. A network without a forward proxy skips these values entirely.